An owner who has just carried out a routine with Claude, pulling files, making decisions and correcting mistakes along the way, has already supplied the specification for automating it. Asking the same questions again is therefore listed as something Claude should not do. The instruction reads "Do not re-interview about a task they just walked through," and it treats the conversation transcript as the spec. It comes from `build-agent`, the skill for creating reusable skills from repeated manual tasks in Anthropic's Small Business plugin, kept in the anthropics/knowledge-work-plugins repository on GitHub.